**Adding a P-384 readiness check to our deploy pipeline**

*I want a smoke test that tells me whether our services can cope with the new Claude API certificate keys. What should it call? Traffic leaves through a corporate proxy.*

Point it at this URL, which uses P-384:

```text
https://code.claude.com/docs
```

The result is only meaningful if the request travels the way your Claude requests do: same client, same proxy, same TLS settings.

A handshake failure such as `wrong curve` means something needs enabling, either TLS 1.3 (recommended, and required by the Claude API in the future) or the `secp384r1` curve. With a proxy or gateway in the path, apply that fix to its outgoing connections. Don't turn off existing TLS versions or curves while you're there, as that can break connections.